An animation studio's shot-review panel has a Halt button, and artists sometimes press it after the agent has already gone quiet. The developer asks whether those late presses need blocking.

The button sends `user.interrupt` to a Claude Managed Agents session. Against a session that is already `idle`, that event is normally a no-op, so a late press usually has no effect.

One case differs, and it matters if the studio uses a self-hosted environment, where its own worker claims work items. When the worker fails the item it claimed, the session sits `idle` with `stop_reason: requires_action` and no error event. There, `user.interrupt` re-queues the work for the next worker claim. In that state the same button puts the job back in line, so the panel may want a separate Retry label for it.